**Could a Terraform change lock Anthropic out of our EFS bucket by accident? The role names look generated.**

They are. Enterprise Frontier Safeguards (EFS) role names carry a 20-character digest that ties them to one Amazon S3 bucket. Never change this line:

```hcl
role_digest = substr(sha256("${local.external_id}/${var.bucket_name}"), 0, 20)
```

Two moves break access. Changing `organization_id` or `user_profile_id` stops the apply; forcing it replaces the roles, and after "Test setup" in the Claude Console has passed, Anthropic can't reach the bucket anymore. Applying the file in a directory from an older setup, whose roles lack the digest (such as `anthropic-efs-ingest`), would delete those roles. Leave older roles as they are and contact Anthropic.